`client.Organization.Analytics.Apps.Chat.Projects.List` is the Anthropic Go SDK method for chat project analytics. The chain of fields follows the URL that it calls, GET `/v1/organizations/analytics/apps/chat/projects`. Besides the `context.Context`, it takes a query of type `anthropic.OrganizationAnalyticsAppChatProjectListParams`. It returns an `error` and a page of project activity typed `*pagination.PageCursor[anthropic.AnalyticsProjectActivity]`.

```go
client.Organization.Analytics.Apps.Chat.Projects.List(
	ctx context.Context,
	query anthropic.OrganizationAnalyticsAppChatProjectListParams,
) (*pagination.PageCursor[anthropic.AnalyticsProjectActivity], error)
```